A math worksheet generator for schools only handles the case where output hits the length limit. Its Python script misses responses that pause for time or during other work, and it leaves those workbooks unfinished.

Resumable Messages, a Claude API beta turned on with `betas=["resumption-2026-10-08"]` and `resumption={"type": "enabled"}`, can return a resumption token at three kinds of stop: `max_tokens`, `server_timeout` and `pause_turn`. With `paused` set to `stream.get_final_message()`, this Python SDK code covers all three:

```python
resumption = None
if details := paused.stop_details:
    match details.type:
        case "max_tokens" | "server_timeout" | "pause_turn":
            resumption = details.resumption

if resumption and resumption.type == "available":
    token = resumption.token
```

The first `if` skips a response without `stop_details`, and the `match` reads `details.resumption` only for those three types. The last check matters because such a stop can come without a token. The script sends a resuming request only when the type is `available`.